**Q: Our managers want it short. If we pick summary-first in Claude for Manufacturing, that trims the root cause report down, doesn't it?**

It doesn't remove anything. The root-cause-capa skill follows the **Report depth** line in the plant's `## Plant context` block, which takes one of two values, `summary-first` or `full`. When the line is absent, the skill treats it as `full`.

With `summary-first`, Claude is to put a short summary above the full document, covering what was found, what it affects and what happens next. Nothing is moved out of the document and nothing is dropped, so every required field still appears below the summary. Managers can read the top, and the complete investigation remains underneath.